**Q: Any real timelines for Datadog's big refactors with Claude Code?**

There are two, both from the July 2026 claude.com article about Datadog's use of Claude Code. Datadog refactored a custom protobuf parser in three days. It also rewrote a metrics control, moving it from FoundationDB to Postgres, in under three months. Both examples belong to the "large refactors" category, one of four kinds of work Datadog's engineers did with Claude Code. The other three were targeted changes, replacing large parts of a system, and building entire systems.